**How a `thinking` value is interpreted per Claude model**

In a Claude API request, the `thinking` field holds the configuration for Claude's reasoning before an answer. Its values are not uniform across models. A model that has only extended thinking, which is deprecated, rejects the adaptive kind with a 400 `invalid_request_error`:

```text
adaptive thinking is not supported on this model
```

The `display` setting inside `thinking` has a model-dependent default too, and many models use `"omitted"`, which returns a signature with no text. Requests that use thinking are subject to limits as well. Reading `capabilities.thinking.types` from the Models API shows which values a given model accepts.